**Where Windsurf went in Claude Code's menus**

A Claude Code user looking for Windsurf in the `/ide` menu, in `/terminal-setup` or in `/scroll-speed` will see a different label from release 2.1.162 (June 3, 2026) onward. The editor rebranded, and Claude Code changed its wording in those three spots to match. The entry to look for is Devin Desktop.